**Keeping numpy below 2.0 on early 2024 builds**

An scvi-tools environment that runs on early 2024 builds may need numpy held to a version under 2.0. The command for doing so is shown below. This advice comes from `environment_setup.md` in the scvi-tools skill of Anthropic's bio-research plugin (knowledge-work-plugins repository), which files the problem under the name "numpy 2.0 issues" and ties it specifically to those early 2024 builds.

```bash
pip install numpy<2.0
```